**Knowing when to run your own tool for a Managed Agents session**

Suppose a Claude Managed Agents agent has a client-run custom tool called `run_tests`. The Python client needs three things when the agent calls it: which tool, with what input, and whether execution is permitted. They arrive as `name`, `input` and `evaluated_permission`, and the last one governs whether to run anything. All three are fields of the streamed `agent.custom_tool_use` event in the beta sessions API.

```python
with client.beta.sessions.events.stream(session_id=session.id) as stream:
    for event in stream:
        if event.type == "agent.custom_tool_use":
            if event.evaluated_permission == "allow":
                result = call_tool(event.name, event.input)  # you write call_tool
```